Tomás is a backend developer at a twelve-person software agency that pays for Claude's Team plan. After a rough weekend outage, he wants Claude helping with incidents in Slack, but he has no administrative role and wonders whether he has to wait for someone else to start.

He can start himself. Claude Tag on-call, which puts Claude on call with a team for incident response in Slack, is available on the Team and Enterprise plans. On the Team plan, any member of the organization can open `claude.ai/oncall` and run setup.

One limit applies: a change that affects the whole organization saves only if the account making it has permission to make it. Tomás can work through setup, but an organization-wide change his account isn't permitted to make won't save. The Enterprise plan is narrower and opens setup only to an Owner or a Claude Tag admin.